**Seeing a system prompt and the offered tools in a trace**

Devon maintains a support bot that runs Claude Code through SDK sessions, with extra instructions appended to its system prompt. When a run goes wrong, he digs through old commits to work out which instructions were live and which tools the model could choose from.

OpenTelemetry tracing can carry both. A trace span is the record of one step in a run, and Claude Code 2.1.346 (December 11, 2026) put more on those spans. It added `OTEL_LOG_SYSTEM_PROMPTS`, which places custom and appended system prompts on trace spans in terminal and SDK sessions. This option is off by default, so Devon has to turn it on before the prompts appear.

The same release changed `OTEL_LOG_TOOL_DETAILS` so that it also puts the names of the tools offered to the model on trace spans. With both enabled, Devon reads the instructions and the tool list from the trace.